**Changing a vault with AWS credentials**

A developer holding an AWS access key ID, secret access key and session token can update a Managed Agents vault, a beta store of credentials for agent sessions, with a SigV4-signed curl request. The signing, token and workspace options in Anthropic's example are:

```bash
--aws-sigv4 "aws:amz:$AWS_REGION:aws-external-anthropic" \
--user "$AWS_ACCESS_KEY_ID:$AWS_SECRET_ACCESS_KEY" \
-H "x-amz-security-token: $AWS_SESSION_TOKEN" \
-H "anthropic-workspace-id: $ANTHROPIC_AWS_WORKSPACE_ID" \
```

They accompany `anthropic-version: 2026-10-21` and `anthropic-beta: managed-agents-2026-04-01`. The destination is `https://aws-external-anthropic.$AWS_REGION.api.aws/v1/vaults/$VAULT_ID`, which is the Update a Vault endpoint on Claude Platform on AWS.